**How to open and use agent view in Claude Code**

Agent view is a screen in the Claude Code CLI that lists your sessions together. It became available on May 11, 2026 as a Research Preview for Pro, Max, Ultra, Team, Enterprise and Claude API plans, and the usual rate limits apply.

**Step 1: Opt in and open the view.** Run the following from your terminal, which is also how you opt in:

```
claude agents
```

If you are already inside a Claude Code session, pressing the left arrow opens agent view as well. This works from any session.

**Step 2: Read the list.** Every row stands for one session and carries four pieces of information: the session itself, whether it needs your input, what its last response contained, and when you last interacted with it.

**Step 3: Peek at a session.** Select a row to see that session's last turn. This preview is called peek, and it does not take you out of the list.

**Step 4: Answer a waiting session.** When a session has stopped for a decision, give your answer inline. The session then picks back up, and you remain in agent view.

**Step 5: Attach when you need more.** Peek covers the last turn. To explore the full transcript of a session, press enter, which attaches you directly to it.